**Q: Our Zoom Video SDK session mixes browser users with Linux and Windows native clients. What format should the custom commands be in so that everyone can read them?**

Use JSON strings. That is the recommendation for cross-platform compatibility in the Web command channel example of the Zoom plugin, part of Anthropic's knowledge-work-plugins repository. The string type of a command differs on each platform: the Web SDK uses a JavaScript string, the Linux SDK uses `const char*` (UTF-8), and the Windows SDK uses `const wchar_t*` (wide). On Web, where `cmdClient` comes from `client.getCommandClient()`, the example builds and sends such a message this way:

```javascript
const message = JSON.stringify({ type, data });
cmdClient.send(message);
```